The `fine-grained-tool-streaming-2025-05-14` beta header of the Claude API turns on fine-grained tool streaming for the tools in a request that leave `eager_input_streaming` unset. Those tools then stream their input as Claude generates it, without buffering or JSON validation, where they would otherwise use buffered streaming. The header has been replaced by the per-tool `eager_input_streaming` field, which is set to `true` on each user-defined tool that needs the behavior.